**Q: Insurance is short on talent. Does DXC connect its use of Claude to that problem?**

It does. Anthropic's customer story about DXC Technology describes insurance as an industry facing a talent crisis and frames the speed Claude brings as added capacity. One example of that speed is regulatory change, where embedding a rule historically took 12 to 18 months across the industry and now takes DXC days. Bill Pieroni, DXC's Global AI, Strategy & Growth Executive, argues that carriers "should be clamoring to increase capacity and competency of their workers."